A backfill and an incremental read move through the Compliance API Activity Feed in opposite directions, so they store different values. The backfill job persists `last_id` and supplies it as `after_id`. The incremental job wants activities newer than those it already holds. It keeps paging until a response reports `has_more` as `false`, saves that last response's `first_id`, and on its next run passes the value without modification:

```text
GET /v1/compliance/activities?before_id={saved first_id}&limit=5000
```

The parameter that points toward newer activities is therefore `before_id`.